**Q: Adding my MCP server to Entra for a Claude connector. Is the bare hostname enough? Does a trailing slash matter?**

The hostname alone won't work if your endpoint has a path, and the trailing slash must be left off. In Microsoft Entra, open the app registration for your protected API, go to **Expose an API**, and add the MCP server URL as an additional Application ID URI. The value has to match exactly, path included. For a server at `https://your-server.example.com/mcp`, enter that string, and avoid both `https://your-server.example.com` and `https://your-server.example.com/mcp/`. Claude sends the full server URL as the OAuth `resource` value, and Entra rejects the token request with `AADSTS9010010` when no Application ID URI matches it.